`toolUseId` is the method on `BetaToolResultBlockParam.builder()` that links a tool result to the call that asked for it in the Anthropic Java SDK's beta API. Its argument is `toolUseBlock.id()`, the ID of the `BetaToolUseBlock` in which Claude requested the tool. After `build()`, the result block is wrapped with `BetaContentBlockParam.ofToolResult(...)`. In this snippet, `result` is the object that the application's tool returned:

```java
BetaContentBlockParam.ofToolResult(BetaToolResultBlockParam.builder()
    .toolUseId(toolUseBlock.id())
    .contentAsJson(result)
    .build());
```